Eighteen points of solve rate, from 57.6% to 75.6%, came with a rise in cost per attempt from $3 to $4 USD at list prices when the per-turn token limit grew from 16,384 to 64,000. Going on to 128,000 produced 68.9%, but neither that single run nor the single 64,000-token run had an attempt cut off, which rules out the limit as the cause. These figures describe Claude Opus 5.5 at `medium`, its default effort, in Anthropic's internal output-cap benchmark of September 19, 2026.